Multiple searches and comprehensive analysis can make tokens go faster in a Claude session, which matters to a paid plan subscriber who is being billed at standard API rates after passing the included limits. That faster consumption is a possibility in Research mode. On Pro, Max, and Ultra plans, usage credits begin to apply to Research sessions once included usage is exceeded.